**Are hex codes the only way to give colors in a Claude Code custom theme? One of my overrides also does nothing at all.**

Hex is only part of it. Values in the `overrides` object of a theme file in `~/.claude/themes/` can take five forms: `#rrggbb`, `#rgb`, `rgb(r,g,b)`, `ansi256(n)`, or `ansi:<name>`. In the last form, `<name>` is one of the 16 standard ANSI color names, such as `red` or `cyanBright`:

```json
{
  "overrides": {
    "error": "ansi:red",
    "success": "#50fa7b"
  }
}
```

As for the override that does nothing, Claude Code ignores unknown tokens and invalid color values. Check that the token name is spelled exactly and that the value fits one of the five forms. A bare `red` without the `ansi:` prefix doesn't match any of them.